**Settings sources that can loosen Claude Code Bash sandboxing**

`~/.claude/settings.json`, which holds a developer's user settings, and the `--settings` flag both let a developer loosen Claude Code's Bash sandboxing, the operating-system limits on where Claude's shell commands write and which hosts they reach. A repository can loosen it too, through entries in its `.claude/settings.json` and `.claude/settings.local.json` files. An organization's managed settings can lock some of these sandbox settings, but not all of them; developers can still add entries to keys such as `excludedCommands`.